**Time-sensitive information in Agent Skills**

Time-sensitive information is content that will become outdated, and an Agent Skill on Claude Platform should leave it out. A Skill is a set of instructions that Claude loads when relevant, and date-dependent wording in those instructions will become wrong. The following is a bad example, because it makes the choice of API depend on a calendar date:

```markdown
If you're doing this before August 2025, use the old API.
After August 2025, use the new API.
```